A newsletter writer covering developer conferences had to explain, in a sentence, how two similarly named Anthropic events differed. Anthropic had supplied its own contrast: "Code with Claude is where you hear what's new. Extended is where you see it in the wild."

The second name refers to Code with Claude: Extended, the added event for independent developers and early-stage founders, whose London edition was dated 20 May 2026. In Anthropic's framing, the main Code with Claude event is the place for news, while Extended shows that work in real use. The London programme for Extended consisted of founder stories, builder deep-dives and laptops-open workshops from Anthropic's Applied AI team.